Thinking blocks written by a previous model should stay in `messages` when a Claude API conversation moves to a different Claude model. The API discards whichever blocks the new model can't read and charges nothing for them. Removing them in client code carries a penalty, the loss of a fallback credit. History without reasoning is fine too: under adaptive thinking, an assistant message lacking a thinking block is valid, even when it came from a model or setting that didn't think.